For an internal operations dashboard, a developer at a drone-survey firm wants a tile that lights up whenever Anthropic staff access data from the firm's report-writing assistant on the Claude API. The first idea is to email Anthropic every month and ask.

Access Transparency does this job. It records access to your data by Anthropic personnel, within the limits of what the feature covers. Recording starts within 2 hours after it turns on, and an event reaches the Activity Feed within 2 business days of the access it describes, so the tile will lag behind real time.

One gap affects the design. On Claude Platform, Access Transparency has no record for data in customer-owned storage. If the assistant's workspace uses Enterprise Frontier Safeguards (EFS, in beta), which writes to the firm's own bucket, the data held there produces no entries.